# How to export your Claude Desktop data before changing computers (Claude for Government)

Claude Desktop connected to Claude for Government can pack your data into a zip file on one computer so that you can import it on another. The feature is optional: your administrator can turn it on, and it works only if your organization allows it. This guide covers the half of the job that happens on the old computer.

**Check two things first.** Claude Desktop must be up to date on both the old and the new computer, and the two computers must run the same operating system.

**Make the zip file.**

1. Open the account menu and select **Settings**.
2. Go to the **Import and export** page.
3. Select **Export**. A dialog opens, and you select **Export** a second time there.
4. Choose where the zip file should be saved.
5. Read the last screen, which lists anything the export skipped.

At step 3 you may find no **Export** button on the page. In that case, update Claude Desktop, then ask your administrator.

**Handle the file carefully.** Claude Desktop does not encrypt the zip file, so keep it private. Carry it to the new computer only by a method your organization permits. Once you no longer need the file, delete every copy of it, including the one you saved on the old computer.

**Hold on to the old computer for now.** The move makes a copy of your data and does not sync the two computers. Your data remains on the old computer after the export, so keep that computer until the move is finished.